**Checking that an agent still meets the standard after a change**

A team that moves its Claude Code agent to a new model, or rewrites a prompt, needs to learn whether the quality of the work has held. The answer comes from a suite that is triggered by changes to the agent's configuration. Claude Academy's AI-native SDLC playbook calls these tests evals and treats them as the AI-native counterpart of stage-gate quality assurance (QA). Some use cases suit a different rhythm, and teams may choose to evaluate offline on a fixed cadence instead of with each change.